**Three kinds of prompt line for Seedance R2V, compared**

The QuickDesign skill in the anthropics/claude-plugins-community repository sorts the sentences of a video-segment prompt by what they describe. Its reference file `first-frame-not-camera-motion.md` concerns multi-segment videos made with Seedance R2V, the reference-to-video capability that the QuickDesign CLI lists under Seedance 2.0.

| Kind of line | What it describes | Verdict | Example |
|---|---|---|---|
| Starting framing | A still composition | Write it | "Medium shot framing chest-up" |
| Action line | What the subject does | Fine when subtle and tied to a specific beat | "Her head turns toward the camera with a soft smile" |
| Camera-motion line | How the lens moves | Avoid | "The camera slowly orbits around her" |

Other recommended framing lines include "Over-the-shoulder, with the laptop screen visible in foreground", "Wide shot, full body in frame, environment dominant" and "Vertical 9:16 selfie POV — face fills the upper two-thirds of the frame". Each one could caption a photograph.

The list of lines to avoid contains "The camera slowly zooms in toward her face throughout the shot", "Slow push-in motion" and "The camera pulls back gradually". An instruction for the camera to stay put is also on it: "Static camera holding the position steady".

The verdicts rest on how the file says Seedance R2V responds. Action lines are respected well. Camera direction within a 4-15 second segment meets one of three outcomes: Seedance ignores it and picks its own motion, Seedance randomizes it so that three segments show three visibly different motion personalities, or the wording becomes prompt noise that competes with the scene description and the quoted speech.